Edited instructions are harder to test than code in the anthropics/healthcare contracts plugin work, since no cheap harness exists for SKILL.md or the `agents/documents-reader-*.md` files. Two consistency checks fill the gap: comparing the tool names mentioned against the MCP server's `tools/list`, and confirming that referenced paths point to real files. A protocol change needs more, namely running at least the mechanical tool calls the text requires, precisely as worded. This guidance for Claude appears in the contracts `verify` skill.